**Review, renewal and escalation commands**

Three commands in the Commercial Counsel plugin of Anthropic's claude-for-legal repository are:

```
/commercial-legal:review [file]
/commercial-legal:renewal-tracker
/commercial-legal:escalation-flagger
```

The first reviews a vendor agreement, NDA or SaaS subscription against the team's playbook. The second shows what is renewing in the next 90 days and when the cancel-by deadlines are. The third matches an issue to the escalation matrix, routes it to the right approver and drafts the ask.